**Our product marketers, enablement team and reps all describe the same competitor differently. I built a custom comparison skill in Claude Cowork. Is it only for me?**

It can be shared with teammates. A skill that you save from a finished competitive comparison task, such as `/competitor-comparison`, carries your positioning, your deck template and your matrix columns. Share it so that PMM (product marketing), sales enablement and the field all give the same answer to the same competitor question. The skill holds the rules you gave Claude when you created it, so review it and make sure it is saved before you pass it on.